**Worked example: one Claude Code marketplace that doesn't update**

Priya uses Claude Code with several plugin marketplaces, the catalogs that Claude Code installs plugins from. One of them, `team-tools`, was pre-populated by an operator. She wants its content brought up to date.

**Step 1: the bulk update.** She runs a bulk `marketplace update`. Her other marketplaces are updated, but `team-tools` is unchanged. This is the expected result when a marketplace is seed-managed: the bulk operation skips it and continues with the remaining ones.

**Step 2: the targeted update.** To find out what is different about `team-tools`, she names it directly:

```shell
claude plugin marketplace update team-tools
```

This time Claude Code reports a failure, with a directory shown in place of `<dir>`:

```text
Marketplace 'team-tools' is seed-managed (<dir>)
```

The output also includes a hint to ask her admin. The message accounts for what she saw in step 1, since it identifies `team-tools` as seed-managed.

**Step 3: the request.** The content of a seed-managed marketplace changes when the person who maintains the seed image updates it. Priya finds out who that is and writes to them:

> Updating `team-tools` in Claude Code fails because the marketplace is seed-managed. Could you update it in the seed image?

**Summary of the outcomes.** For a seed-managed marketplace, a bulk update skips it, an update by name fails with the `is seed-managed` message, and a request to the seed image's maintainer is the way to get new content.